# Review Notes: A Corrective PR Opened During MCP Hard Freeze

These comments review a hypothetical pull request (PR) against the Model Context Protocol (MCP) specification. It was opened in hard freeze, the last month before release, and fixes a critical security vulnerability in a new feature. The rules applied come from SEP-3398, the MCP process proposal accepted 2026-10-14.

**Comment 1: "The Core Maintainer vote passed, so this can merge."**
Not yet. Merging waits for approval and validation together. Affected implementation maintainers have to review the change, and the relevant regression and conformance checks have to run.

**Comment 2: the fix alters observable protocol behavior.**
In that case the applicable conformance coverage must be updated as part of the work.

**Comment 3: the author plans to post validation results publicly.**
The vulnerability is under embargo. Security-sensitive details go through MCP's existing security reporting and disclosure process, which means the record of the decision and its validation stays in the restricted channel for now and is published when disclosure permits.

**Comment 4: follow-up is missing.**
The vote, the decision, the validation results, and any changed implementation guidance all need to be recorded. Affected SDK maintainers must be notified, and both the release notes and the SDK readiness summary, the public status record kept by release managers, need updating.

**Comment 5: "If the checks fail, we can simply delete the feature."**
Removal is available when a defect cannot be corrected safely in time, but it is not a shortcut. Taking out the new feature and the changes that depend on it requires a qualifying emergency and approval by the same full Core Maintainer vote. Whatever remains of the specification proceeds on schedule.